**Q: New to this. Do I need several agents to safely research online and then edit records with Claude Managed Agents?**

Not necessarily. Claude Managed Agents (beta) has three recommended designs for an agent that reads untrusted input and also acts, and only one uses multiple agents:

1. **One narrow custom tool.** Your application runs it, checks its input, and holds the credential.
2. **A person's approval.** Set `always_ask` on the powerful tool so that someone approves each call.
3. **A three-agent split.** In one multiagent session, a lead agent assigns tasks to a fetcher, which reads the web, and a writer, which changes files or records.

Agents in one session share the sandbox, its files and the vault credentials, so the split separates only their tools and conversations.